**What should I call my MCP App's entry point tool in Claude?**

*I was going to title it "Example Studio for Claude by way of our Anthropic integration". Any rules, or can I skip the title altogether?*

Don't skip it, and don't use that one. A tool marked as a global entry point, which lets Claude list your MCP App on the Artifacts page, should have a `title`, because Claude shows it alongside the connector's name. Keep it to 60 characters or fewer, and omit both Claude's name and Anthropic's name. Something short works:

```json
"title": "Example Studio"
```